**`tools/list` as the refresh step after an MCP notification**

`tools/list` is the Model Context Protocol (MCP) request that returns a server's available tools, and a client typically sends it again upon receiving `notifications/tools/list_changed`. The new request carries the standard `_meta` fields. This refresh cycle keeps the client's understanding of the available tools current. The example uses protocol version 2026-07-28:

```json
{
  "jsonrpc": "2.0",
  "id": 5,
  "method": "tools/list",
  "params": {
    "_meta": {
      "io.modelcontextprotocol/protocolVersion": "2026-07-28",
      "io.modelcontextprotocol/clientInfo": {
        "name": "example-client",
        "version": "1.0.0"
      },
      "io.modelcontextprotocol/clientCapabilities": {
        "elicitation": {}
      }
    }
  }
}
```